"Will it work with the programs I already have open all day?" asked a product designer who plans in Notion and draws in Figma on his laptop. Both tools were on the list when Anthropic launched its Claude connectors directory on July 14, 2025. A connector links Claude to an outside app, and at that launch Anthropic featured new ones built by its partners. They came in two kinds. Some reached remote services like Notion, Canva, and Stripe. Others reached local desktop applications like Figma, Socket, and Prisma. For the designer, Notion fell in the remote group, which at launch required a paid plan, and Figma fell in the local group, whose extensions were available through the Claude Desktop app.